**Present state and past states come from different calls**

Showing a "current" and a "previous" view of an agent's memory side by side requires two kinds of request in Claude Managed Agents memory stores (beta). Past states live in memory versions, the immutable `memver_...` snapshots of each change, and the version endpoints supply those that are still retained. The present state comes from the live read, which always yields the latest version. In the Python SDK that read is `client.beta.memory_stores.memories.retrieve(mem.id, memory_store_id=store.id)`, and the text is in the result's `content` field.